Staying on the release before Claude Fable 5.1 is possible, since it is still served, and the tier, limits and per-token prices are the same. The difference shows up in workloads that lean on prompt caching: a million tokens read from the cache cost $1 there and $0.25 on Claude Fable 5.1. New projects should prefer `claude-fable-5-2` over that earlier pair, Claude Fable 5 (`claude-fable-5`) and Claude Mythos 5 (`claude-mythos-5`).